**Where do I find my MCP tunnel's hostname in the Claude Console, and how does it relate to my proxy routes?**

Open the tunnel from the MCP tunnels page. Its detail page has two sections: **Connection**, which shows the **Domain** and the **Token**, and **Certificates**. The Domain is assigned automatically when the tunnel is created and has the form `abcd1234.tunnel.anthropic.com`. Copy it from there.

The routes of the proxy in your tunnel stack (the software you run inside your private network) are subdomains of that value. A route named `wiki`, for example, is reached at `wiki.abcd1234.tunnel.anthropic.com`. MCP tunnels, which carry traffic to MCP servers in your private network, are in research preview on Claude Platform, and you have to request access.